The operations lead at a pet supply store wants to know exactly what an AI assistant could do to the store's social posts before he connects it. Can it only read them, or can it also write, change and remove them?

The Buffer plugin's page in the Claude Marketplace lists the tools, meaning the named actions, that Claude gets. Five deal with posts:

```
create_post
edit_post
delete_post
get_post
list_posts
```

By their names, these cover making a post, changing one, deleting one, fetching a single post and listing posts. A sixth tool, `get_aggregated_post_metrics`, is for post metrics. The answer to his question is that the set includes writing and deleting as well as reading. If he wants a review step, he can ask Claude to save posts as drafts, and nothing publishes until he approves it in Buffer.